`client.Messages.New()`, the non-streaming Messages call in the Anthropic Go SDK, times out after 10 minutes per attempt by default. A second default covers all requests to the Claude API: on each attempt, the default HTTP client waits no longer than 10 minutes for the response headers. Neither of these caps how long a stream lasts in total. Limiting a whole call takes a context that has a timeout, passed as the call's first argument:

```go
ctx, cancel := context.WithTimeout(context.Background(), 5*time.Minute)
defer cancel()
```